Suppose a Java chat loop marks its cached block with `CacheControlEphemeral` and wants cache diagnostics from the Claude API. The loop can stay on `client.messages()`, as the feature is non-beta. After turn one, every request supplies `.previousMessageId(previous.id())`. Turn one supplies `null`, written with a `(String)` cast so that the call is not ambiguous:

```java
DiagnosticsParam.builder().previousMessageId((String) null).build()
```

In the Anthropic Java SDK, this `DiagnosticsParam` is passed to the request's `.diagnostics(...)` method.